To save time, a junior buyer plans to write one message to all four machining shops and put them on the CC line together.

Step 9 of the `supplier-quote-request` skill in the Claude for Manufacturing plugin rules that out. It calls for one email draft per supplier, addressed to that supplier only, and never one email with every bidder in To or CC. A shared message "hands each of them the competition's names," so each shop would learn exactly who it is bidding against.

For four shops, the junior buyer gets four separate drafts. The request-for-quote (RFQ) package is not pasted into them. It rides along as an attachment that the buyer adds, and each email names the package by its title and revision so the supplier knows which document it refers to. The buyer then sends each one.